The 10-minute wait in Enterprise Frontier Safeguards (EFS) verification separates the first sign of success from production use. It applies to a platform on Claude Platform that holds the bucket and has sent test requests through the workspace with EFS on. The clock starts when the first new object appears under `slab/` or `safeguards-data/slab/`, and real traffic follows only after those 10 minutes have passed.